# Design Note: Thin MCP Wrappers Over Existing Workflow Systems

**Context.** Many workflow-driven systems already track execution, with status metadata, monitoring and data retention policies built in. This note summarizes how the Model Context Protocol (MCP) proposal SEP-1686 (Tasks, created 2025-10-20) intended MCP servers to relate to them. The SEP is a historical record of the experimental tasks feature in the `2025-11-25` specification, and the draft specification moves tasks to the `io.modelcontextprotocol/tasks` extension (SEP-2663). A task, in this design, is a durable state machine that wraps a request and is meant for polling and deferred result retrieval.

**Problem.** Amazon's use cases led the authors to state that actively tracking tool calls and deferring results is a real requirement for such MCP deployments in production. The two earlier routes were unattractive: hand the polling to the agent, or build an MCP server whose only job is to poll another service.

**Approach.** The server stays thin and leaves the hard parts where they already live.

- *State.* AWS Step Functions, Workflows for Google Cloud and CI/CD platforms hold execution state, logs and results. An MCP server can expose their existing APIs, and a fallible agent is not made responsible for polling.
- *Monitoring.* Execution takes place almost entirely inside the existing workflow-management system, so current monitoring, alerting and observability tools keep working with no changes.
- *Implementation effort.* Server implementers have no new state management, persistence or monitoring infrastructure to build. Their work is the protocol mapping from their existing APIs to tasks.

**Consequence.** The workflow service goes on managing its own state and keeps its existing reliability, while the MCP layer translates between that service's API and the task model.